**Self-hosted sandboxes for Managed Agents in the `ant` CLI**

*Question:* A colleague told me `ant` has nothing for people who want to host the Managed Agents sandbox themselves. We'd like to host ours, so I'm hoping they're wrong. Are they?

*Answer:* Your colleague's information predates May 19, 2026. On 2026-05-19, version 1.9.0 of Anthropic's `ant` CLI (anthropics/anthropic-cli) added client support for self-hosted sandboxes in Managed Agents, abbreviated CMA, and the release included sandbox helpers. Any version up to 1.8.0 (2026-05-13) comes before that change, which may be what your colleague was using. For a self-hosted sandbox setup, 1.9.0 is the release where the support and its helpers first appeared.